A Windows fleet manager wants to stop developers from opening WSL sessions in Claude Desktop. He adds the setting to the configuration that his bootstrap server sends, and nothing changes. He tries a local configuration file next, with the same result.

The key he wants is `disableWslSessions`, a boolean that blocks WSL sessions, found in JSON as `workspace.disableWslSessions`. The Claude Desktop v4.23118.0 (2026-11-05) notes stated that it is read from an MDM profile only. A value in a local configuration file is ignored, and so is a value served by a bootstrap server or the Admin Console.

The fix is to move the key into the MDM profile and set it to `true` there. Earlier versions already read this key; v4.23118.0 only added it to the configuration reference.